# Worked example: exporting a Q1 2025 Transaction Ledger from TRES Finance

A user of the TRES Finance plugin for Claude Code asks for a Transaction Ledger covering Q1 2025. The plugin's tres-report-create skill requires scope to be settled before anything is triggered. The report type, which is mandatory, is known here. The date range is given; had a required range been missing, Claude would have to ask. Currency defaults to `"usd"` because the user named no other. An analysis goal matters only when the user wants the data analyzed, and then it defaults to a general summary of totals, top items and trends.

LEDGER reports, like AUDIT_LOG reports, take their range through `timestamp_Gte` and `timestamp_Lte` in ISO 8601, so Q1 2025 runs from `2025-01-01T00:00:00Z` to `2025-03-31T23:59:59Z`.

```graphql
query($limit: Int, $offset: Int, $timestamp_Gte: DateTime, $timestamp_Lte: DateTime,
      $exportFormat: String, $exportName: String, $currency: String, $outputFormat: ReportOutputFormat) {
  transaction(limit: $limit, offset: $offset, timestamp_Gte: $timestamp_Gte,
              timestamp_Lte: $timestamp_Lte, exportFormat: $exportFormat,
              exportName: $exportName, currency: $currency, outputFormat: $outputFormat) {
    results { id }
    totalCount
  }
}
```

```json
{
  "limit": 1,
  "offset": 0,
  "timestamp_Gte": "2025-01-01T00:00:00Z",
  "timestamp_Lte": "2025-03-31T23:59:59Z",
  "exportFormat": "BASIC_RAW_TRANSACTIONS",
  "exportName": "Transaction Ledger Q1 2025",
  "currency": "usd",
  "outputFormat": "CSV"
}
```

Four parameters that the skill says always to include appear above. `exportFormat` is the UPPER_CASE catalog value. `exportName` is descriptive and unique, since it is used later to match the report while polling. `currency` is `"usd"` unless told otherwise. `outputFormat` is `"CSV"` for downstream analysis or `"XLSX"` when the user wants a spreadsheet.

The declarations matter too: `exportFormat`, `exportName` and `currency` are `String`, `outputFormat` is `ReportOutputFormat` rather than `String`, and both timestamps are `DateTime` rather than `String`. Filters unused here, namely `identifier_In`, `children_Asset_AssetClass_In` and `children_BelongsTo_In`, are declared `[String]`, not `[ID]`.